Microsoft Docs, a plugin in the Claude marketplace, grounds Claude's responses in first-party Microsoft content, meaning the documentation that Microsoft itself publishes on learn.microsoft.com. Its marketplace listing says that this grounding helps prevent hallucinations. The same listing describes the technical information that the plugin provides as accurate and up-to-date. Both statements are the listing's own claims about the plugin.